**Why pass rate is not a complete eval report**

Someone choosing between models, prompts or configurations on the Claude API usually wants to know how much quality a given spend and response time will buy. A table holding only pass rates seldom settles that. The report needs each variant's cost and latency beside its score, led by absolute values, so that a reader can see what is traded for higher quality. This practice is reporting perf alongside quality.